**Q: My partner wants a newsletter highlighting only our best stock calls. I told him that sounds like it breaks a fair-and-balanced rule. Would the Claude for Financial Advisors checklist flag it?**

It would. In the SEC compliance checklist of Anthropic's plugin (rules as of July 2026), the fifth of seven general prohibitions under Rule 206(4)-1(a), the Marketing Rule, covers references to specific investment advice that are not fair and balanced, with cherry-picked winners as the example. The fourth flags discussion of potential benefits without fair and balanced treatment of material risks or limitations. The sixth flags including or excluding performance results, or presenting time periods, in a manner that is not fair and balanced. The seventh catches content that is otherwise materially misleading.